Level 4 is the Claude Cowork adoption level that Anthropic's guide "Deploying Claude across your organization" defines as "a curated, maintained bundle of skills, subagents, and connectors that defines how a department works with Claude." The guide says it changes onboarding. A new hire who installs the department's plugin on day one starts at Level 2 instead of Level 0, the chat-only stage, and the guide says the floor for the whole team rises as a result.